**Whose rates apply when the backup model answers?**

*I called Claude Opus 5.5, so I assumed the whole thing is billed as Opus 5.5.*

The retry isn't. With client-side fallback, the beta SDK middleware for the Claude Messages API, each retry is a separate request charged at the prices of the fallback model that receives it. Take this Python setup:

```python
from anthropic import Anthropic, BetaRefusalFallbackMiddleware

client = Anthropic(
    middleware=[BetaRefusalFallbackMiddleware([{"model": "claude-opus-4-8"}])],
)
```

If a request to `claude-opus-5-5` is refused, the retry goes to `claude-opus-4-8` and costs that model's prices. With a longer list, every further retry is another request at its own model's prices. The refusal itself is also billed in some cases, so don't assume that it's free.